**Sharing dictation recordings with Anthropic**

*I dictate to Claude on my phone every day and would happily contribute my recordings if that makes the speech features better. Can I, and does my plan matter?*

You can if you are on the Free, Pro, Max, or Ultra plan. Users on those four plans can choose to share recordings from dictation, the speech-to-text prompt feature in Claude for iOS and Android, to help Anthropic improve both dictation and voice mode, which is the feature for full spoken conversations. Sharing is a choice you make. The default is that Anthropic deletes your audio recording once your speech has been converted to text, while the prompt stays in your chat history as text.